The `max_tokens` check in a Python manual streaming tool loop is placed after the exit for responses without `tool_use` blocks:

```python
tool_uses = [b for b in response.content if b.type == "tool_use"]
if response.stop_reason in ("end_turn", "refusal") or not tool_uses:
    break
if response.stop_reason == "max_tokens":
    raise RuntimeError("tool input truncated; retry with a higher max_tokens")
```

Because of this order, the error is raised only when a truncated Claude API turn contains tool calls. A cut-off tool input parses into a partial object that looks valid, so it must not be run. The remedy is a retry with a larger `max_tokens` value.